Lab-sample tracking agents at a veterinary clinic network each get their own token for an outside results tool. The team runs the agent server itself and wants to fall back to version 0.17, reusing today's configuration unchanged. That server won't start.

The per-agent tokens come from workload authorization grants (WAG), a beta feature of self-hosted Claude Managed Agents. The server signs a short-lived JWT that identifies the agent and trades it at an authorization server for an OAuth access token. The feature is configured under `agent_identity.wag`. Release 0.17 and earlier releases lack grants, and they can't start while `agent_identity.wag` is set.

Take `agent_identity.wag` out of the configuration that the old release will use. The old release won't obtain tokens through grants. Before rolling back, save the API's record of each active `wag` credential, and leave those credentials and their vaults in place.